**Getting a description, comparison or count from a picture**

An application sometimes needs to know what a picture shows, how several pictures differ, or how many objects appear in one. Other cases call for a more complex visual analysis. All of these can be handled by including the images in a Claude API message and asking Claude to examine them. The feature that makes this possible is Claude's vision capability, which accepts images as part of a message.